Beta is the status of async tools in Claude Managed Agents on each platform that offers them. There are three: Claude Models on Google Cloud (Anthropic managed), Claude Platform on AWS, and the Claude API. The feature, available on select models, allows an agent to respond to messages and keep working while the tool calls it started are running.